Diners at a restaurant's ordering tablet won't stare at a spinner for long, yet the Rust backend keeps waiting when a Claude request stalls. The developer wants a shorter limit overall and an even tighter one for wine suggestions.

Requests in the Anthropic Rust SDK (beta) time out after 10 minutes by default. The `timeout()` method takes a `Duration` and works at two levels. On `ClientBuilder` it sets the default for all requests. Chained on a call before `.await`, it applies to that request alone.

```rust
let client = ClientBuilder::from_env()
    .timeout(Duration::from_mins(1))
    .build()?;

let message = client
    .messages()
    .create(params)
    .timeout(Duration::from_secs(20))
    .await?;
```

Here the client's default becomes one minute, while the wine suggestion gets 20 seconds. Timeouts are among the errors that the SDK retries, up to two times by default, and `max_retries()` changes that count.